**The Bedrock base URL field and Claude Code**

**Bedrock base URL**, like the same field for another cloud provider, sits on the Enterprise Admin Console's **Connection** page. When it is filled in, Claude Code sends model requests to that address, as Claude Desktop does. Whoever runs the address receives developers' prompts and what signs each request: a token from the **Helper script** or identity provider, a Google Cloud or Azure token, or an AWS signature and session token. That credential can come from a developer's own cloud sign-in. Claude Code versions before 2.1.336 use the provider set on the computer instead, and don't start if the computer sets none.